# How to build and launch the Kotlin MCP client

The Model Context Protocol (MCP) client tutorial for Kotlin produces a command-line chatbot that connects Claude to the tools of an MCP server. These steps take the finished project to a first answer.

**1. Check the JDK.** The installed JDK must be version 17 or higher. JDK version errors during the build are resolved by meeting that requirement.

**2. Set the key.** The program reads `ANTHROPIC_API_KEY` with `System.getenv`, and `main` refuses to continue when the value is missing or blank. It also stops with a usage message when no server path argument is given.

**3. Build the shadow JAR.** A shadow JAR bundles the client with all of its dependencies. Both `./gradlew build` and `./gradlew shadowJar` create it. Do not use `./gradlew jar` for this.

**4. Run it against a server.** The argument is the path to the server file:

```bash
./gradlew build

java -jar build/libs/kotlin-mcp-client-0.1.0-all.jar path/to/server.jar # JVM server
java -jar build/libs/kotlin-mcp-client-0.1.0-all.jar path/to/server.py  # Python server
java -jar build/libs/kotlin-mcp-client-0.1.0-all.jar path/to/build/index.js # Node server
```

Gradle can also launch the client directly:

```bash
./gradlew run --args="path/to/server.jar"
```

**5. Watch the startup sequence.** The client connects to the server you named, lists the tools that server offers, and opens an interactive chat. In that session you type queries, see tool executions and read the responses from Claude.

**6. Wait for the first answer.** The first response might need up to 30 seconds, because the server is initializing, Claude is processing the query and tools are running. That delay is normal, so leave the process alone during it. Later responses typically arrive faster.